**Delete a Vault and Archive a Vault**

Delete a Vault and Archive a Vault are two separate operations in the Claude API's beta Vaults API. They differ in both method and path. Deletion uses the DELETE method on the vault's own path, while archiving uses POST on that path with `/archive` appended.

```
DELETE /v1/vaults/{vault_id}
POST /v1/vaults/{vault_id}/archive
```

The `{vault_id}` placeholder identifies the vault in each request.